Q: Since Serval is on Claude Marketplace, does Anthropic vouch for everything its listing says? And whose terms would we be agreeing to?

A: Anthropic does not vouch for it. The Claude Marketplace listing for Serval states that providers are responsible for their product descriptions and product content, and that Anthropic does not warrant that provider content is accurate, complete, or error-free. On terms, the listing says that by purchasing, deploying, accessing, or using the product, you agree to comply with the provider's terms of service, along with the terms of any applicable open source software licenses bundled with the product. The descriptions of Serval's features on that page are therefore the provider's responsibility.